A brewery's inventory-chat developer is about to sign in with organization-administration rights for a ten-minute task. He wants his terminal back on its usual login when he is done.

In the `ant` CLI for the Claude API, a login that names a profile (a saved login) makes that profile active. So he records the current one first and restores it afterwards:

```sh
ant profile list                 # the active profile is marked with *
ant auth login --profile admin --admin --base-url https://api.anthropic.com
ant profile activate <profile>   # the one that was marked
```

If nothing was marked, or the privileged profile was, he activates another profile from that list. `--admin` needs `ant` 1.39.0 or later.

Only when no other profile exists does he run `env -u ANTHROPIC_BASE_URL ant auth logout --all`, which removes every profile and credential. If Claude Code's sandbox refuses one of these commands, the user types it after `!`.